**Corrupted YUV video file from the Zoom Meeting SDK on Windows**

A YUV video file that is corrupted when played results from mixed resolutions or incorrect parameters, according to the Zoom plugin's Windows reference in Anthropic's knowledge-work-plugins repository. The fix has three steps:

1. Check the console output for resolution changes.
2. Create a new file when the resolution changes.
3. Verify that the ffmpeg command matches the actual resolution, as in this 1280x720 example:

```cmd
ffmpeg -video_size 1280x720 -pixel_format yuv420p -f rawvideo -i output.yuv output.mp4
```